Tomasz is hand-writing messages to test a calendar server and wants to fetch June 2027 availability, but his first attempt contained only the address. In Model Context Protocol (MCP) version 2026-07-28, an AI application reads a resource (read-only context data with a URI) through a JSON-RPC `resources/read` request, and every request carries the protocol version and client capabilities in `_meta`:

```json
{
  "jsonrpc": "2.0",
  "id": 2,
  "method": "resources/read",
  "params": {
    "uri": "calendar://events/2027-06",
    "_meta": {
      "io.modelcontextprotocol/protocolVersion": "2026-07-28",
      "io.modelcontextprotocol/clientInfo": {
        "name": "example-client",
        "version": "1.0.0"
      },
      "io.modelcontextprotocol/clientCapabilities": {
        "elicitation": {}
      }
    }
  }
}
```

The `uri` parameter names the resource to read. Inside `_meta`, `protocolVersion` states the MCP version, `clientInfo` gives the client's name and version, and `clientCapabilities` describes the client's capabilities. Tomasz adds the `_meta` block inside `params`, beside `uri`.